**Q: I'm a developer who mostly receives Sketch files from designers. What can Claude get out of them for me?**

Two uses in the Sketch listing on the Claude marketplace concern output: "Organize and export assets" and "Generate screens and components as code". According to that listing, Sketch's MCP server lets you work with Claude to sort and export a design's assets, and to produce code for whole screens as well as for individual components. The MCP server is the local connection between Claude and Sketch. It is built in to the Sketch Mac app and runs on your device with any open document, so Sketch must be running and a document must be open before you start the server from the command bar.